**The marketer owns the voice**

When a legal review proposes new wording for marketing copy, the voice still belongs to the marketer. Anthropic's claude-for-legal repository draws that line for one of its product-legal skills, which repairs problems in copy and offers alternative phrasing that preserves the energy, without authoring the marketing itself. That skill is marketing-claims-review, invoked as `/product-legal:marketing-claims-review` followed by pasted copy or a file path.